ads-manager is one of the items included in the AdWhispr Ads & Marketing Agent plugin in the Claude marketplace. The listing says it manages and optimizes the user's own ad accounts from chat. It reads what is spending and converting, finds the leak, and makes "the one change that matters." A preview is shown before anything applies.